Being able to call a Claude model and having unrestricted zero data retention (ZDR) eligibility for that call are separate matters. Every model is available through the Messages API, and the API is eligible for ZDR, yet that eligibility is not unconditional. The limit concerns one group of models: restrictions apply to Covered Models.